After a merger, two publishing houses began sharing a manuscript intake agent, and an engineer copied an API key from the other house's account into its scripts. A vault request then failed with a 403 beginning `The organization that sent this request is not allowed from this sandbox.` The scripts run in a `limited` cloud sandbox on Claude Managed Agents, a beta feature.

The Claude API returns this message for vault or vault credential requests from a `limited` sandbox when another organization owns the key. A valid key can receive it, because the cause is the key's ownership.

The engineer should move the vault call out of the sandbox. Adding hostnames to `allowed_hosts` has no effect on this error, and `unrestricted` networking is the wrong response because anything in the sandbox could then leave it.